**`voyageai` on pip: one command, one version requirement**

`voyageai` is Voyage AI's official Python package for obtaining embeddings, the vectors that represent text for semantic similarity. The same command installs it or upgrades an existing copy:

```bash
pip install -U voyageai
```

A version condition applies when the credential is a model API key created in MongoDB Atlas. Such a key requires version 0.3.7 or later of the package, and releases older than 0.3.7 can't be used with it.